**Bundling other plugins' skills into one plugin**

A Claude Code marketplace operator may want a meta-plugin, one whose `skills/` directory points at skills that other plugins in the marketplace already define. A symlink does the job, and the linked content gets copied into the cache along with the plugin, except for installs from a local path or a default `copy`-mode `command` source, where the link is skipped. Windows authors either enable Developer Mode or run `mklink /D` in an elevated Command Prompt. The `ln` form looks like this:

```bash
ln -s ../../shared-plugin/skills/foo ./skills/foo
```